Lena is writing a quarterly export of every request for a larger spending allowance. She fetched the first batch, then tried sending the number 2 to get the second batch, as she does with another vendor's service.

The Claude API's List Spend Limit Increase Requests endpoint, `GET /v1/organizations/spend_limit_increase_requests`, does not count pages that way. It paginates with a cursor, a string that marks where to continue. Each response has a `next_page` field, and the optional `page` query parameter takes that value from a previous response. The cursor is opaque, so Lena passes it along unchanged instead of parsing or constructing it.

```bash
curl -G https://api.anthropic.com/v1/organizations/spend_limit_increase_requests \
    --data-urlencode "page=$NEXT_PAGE" \
    -H 'anthropic-version: 2026-10-21' \
    -H "Authorization: Bearer $ANTHROPIC_API_KEY"
```

Here `$NEXT_PAGE` holds the earlier response's `next_page`. Her first call omits `page`, and `next_page` can be null, leaving no cursor to send.